# How to find the payment for a known bill with the TRES matching skill

These are the steps that the `tres-invoice-bill-matching` skill (TRES Finance plugin for Claude Code) gives Claude when a user supplies a bill number and no transaction hash.

1. **Resolve the identifier.** The default order is `erpInvoices`, then `erpBills`, but a user who said "bill" reverses it. If the lookup by `id` comes back empty, retry with `freeText: $userInput`.
2. **Ask for an approximate payment date.** Remind the user that a transaction hash is fastest. If the user can't be specific, use `[dateCreated, dateCreated + 60 days]`. The skill's reasoning is that payments happen on or after the bill date, usually within days.
3. **Query `transaction` with server-side filters** so the entire ledger isn't pulled:
   - `platform`, for example `"ethereum"`
   - `timestamp_Gte` and `timestamp_Lte` for the date window
   - `children_Asset_Identifier_In`, set to the bill's `configuredAsset.identifier`
   - `children_FiatValue_Between` for a window such as ±20% around `origAmount`
   - optionally `children_BalanceFactor: -1`, which selects outflows
4. **Format the fiat window as a string.** It holds two comma-separated numbers, so a $0.50 bill looks like this:

   ```graphql
   children_FiatValue_Between: "0.4,0.6"
   ```

   Add `children_Amount_Between` only when the fiat price can't be trusted, as with pre-priced historical assets.
5. **Narrow before presenting.** If the set is still large, ask for a tighter date or an amount refinement.
6. **List up to 5 transactions**, each with truncated hash, shortened sender → recipient addresses, token amount and symbol, fiat value and timestamp. When nothing matches well, say so and ask for a hash.